Three questions landed on the technical co-founder of an event-ticketing startup in early July 2024, ahead of a festival on-sale. How many dollars had the Claude-powered event-description writer cost? Which API key accounted for the traffic? And what request ceilings applied to the account right now?

New tabs released in the Developer Console on June 27, 2024 held the answers. The Usage tab (`console.anthropic.com/settings/usage`) and the Cost tab (`console.anthropic.com/settings/cost`) showed API usage and billing broken down by dollar amount, token count, and API keys. The Rate Limits tab (`console.anthropic.com/settings/limits`) showed the current API rate limits.

The co-founder could take the dollar amount and the per-key breakdown from the Usage and Cost tabs, then open the Rate Limits tab to check the current limits before the on-sale began.